Dmitri, an open-source maintainer, wants assurance that a Claude Code session does not end before the tests have run and the build has passed.

A Stop hook handles this. According to the plugin-dev hook-development skill, it executes when the main agent considers stopping and is used to validate completeness. The skill's example uses the matcher "*" and this prompt: "Verify task completion: tests run, build succeeded, questions answered. Return 'approve' to stop or 'block' with reason to continue." The decision output looks like this:

```json
{
  "decision": "approve|block",
  "reason": "Explanation",
  "systemMessage": "Additional context"
}
```

A `decision` of "approve" lets the agent stop. A `decision` of "block" means the work continues, with `reason` giving the explanation and `systemMessage` supplying additional context.